Mei, a platform engineer at a logistics firm, wants to know how many processes and threads a single Claude Code session uses. Her first try on the live fleet failed because the test session landed on a different machine than the one she was watching.

Claude Code self-hosted environments (public beta on Team and Enterprise plans) route sessions to an environment, not to a particular runner. To measure one session, she should isolate one runner:

- Start it at `--capacity 1`, with nothing else in its container or systemd unit.
- Use a host that runs no other runner, which on Kubernetes means the node, so its process is easy to pick out.
- Make it the only runner in its environment, such as one created for the test.

She should hold off starting a session until she has located the runner's cgroup directory, since she needs it before the build begins.